**`401` `authentication_error` carries no diagnostic detail**

A `401` `authentication_error` from `POST /v1/oauth/token`, the Workload Identity Federation exchange endpoint on Claude Platform, is opaque by design. Whichever check rejected the JWT, the message reads `Authentication failed`, because a distinguishable error would let a caller probe rule configuration. The text therefore can't tell you what to fix. The deny reason is recorded elsewhere, in the authentication history of the Claude Console.